**When a quote line needs no CAD model**

Building a model is unnecessary when the plant already holds a current-revision routing for the part, because that routing serves as the basis. Such a line is modeled only on the estimator's request for a cross-check, and it stops at the Gate 3 estimator review regardless. A routing for a different revision does not qualify: it is treated as superseded and named so that nobody prices from it, leaving the line without a routing. Lines without a routing get modeled. This per-line decision governs step 7, the design step, of the rfq-to-quote skill in the Claude for Manufacturing plugin.